**"It failed again this morning"**

Help desk lead Marcus collects screenshots from staff at a university press whenever Cowork seems to fail, and the screenshots rarely say when or how often. Cowork's OpenTelemetry monitoring records those failures directly. It is available on Team and Enterprise plans once an admin sets a collector endpoint in **Organization settings > Data and privacy**, and sessions on a user's computer need Claude desktop app 1.1.4173 or later.

Whenever an API request to Claude fails, Cowork logs an `api_error` event. In addition to standard attributes such as `session.id`, it has `event.timestamp`, `event.sequence`, `model`, `error` (the error message), `status_code`, `duration_ms`, `attempt` (the attempt number for retried requests), and `speed` (`"fast"` or `"normal"`).

Marcus filters by timestamp to find the morning's failures, reads `error` and `status_code`, and checks `attempt` to see which requests were retries.